Finding out which regions and instance sizes exist, or what the latest version is, maps to the tools `list_regions`, `list_instance_sizes` and `get_latest_version`. Listing instances, listing deleted ones, and fetching an instance or its credentials map to `list_instances`, `list_deleted_instances`, `get_instance` and `get_instance_credentials`. These lookup tools come with the Ultipa MCP (Model Context Protocol) server, a Claude marketplace plugin.